Identifying kin who can support a child and helping families access critical resources were named as future applications of Claude in child welfare, on the condition that human judgment always stays at the center. They were part of a plan, as of Anthropic's customer case study, to extend Claude across the entire child welfare continuum without giving up a commitment to human-led AI. The company with that plan was Binti.